**Glossary of hillclimb report terms (state schema v2)**

A hillclimb eval report is built in two steps: an adapter reads the run directory and produces `state.json`, and a renderer turns that file into `report.html`. These terms describe the objects inside the file.

**Example.** One row of the eval set. Only `id`, `prompt` and `results` are required.

```ts
{
  id: string,
  prompt: string,
  split?: "train" | "val" | "test",
  tags?: string[],
  meta?: { [k]: any },
  attachments?: Attachment[],
  results: { [variant_id]: RepResult[] },
}
```

**Variant.** One version of the thing under test, with an id such as `baseline` or `v1`.

**RepResult.** The record of one repetition (rep) of a variant on an example. Its fields are `rep`, `status`, `scores`, `explanation`, `model`, `perf`, `attachment` and `transcript`. All of them can be left out except `scores`, a `{ [metric_id]: number }` map. `rep` counts from 0 and falls back to the position in the array.

**Attachment.** An artifact shown in the report. It must have `ref`, a string holding a path relative to the flow root, a `data:` URI or a URL. `alt` is optional, and a missing `kind` is inferred from `ref`.

**PairedDelta.** A case-by-case comparison of a variant with a reference. Each case contributes the variant's average over its reps minus the reference's average over its reps, and `mean` averages those differences. `n` counts the cases used, which are only those present in both variants.

**Significant.** A boolean on `PairedDelta`. It is true when the Wald confidence interval over the per-case deltas, bounded by `ci_lo` and `ci_hi`, excludes zero.